# Logging in the Claude apps gateway

Everything a Claude apps gateway logs goes to stderr, in two streams. Operational logs are written for people: lines starting with `[gateway]` that report boot, warnings, and upstream errors. Audit events are single-line JSON, one for each security-relevant event, and you gather them by piping stderr to a log aggregator.

Audit event names follow a prefix pattern. The emitted events include:

- Configuration and policy: `config.load`, `managed.serve`
- Sessions: `session.mint`, `session.refresh`
- Device sign-in: `device.authorize`, `device.verify`, `device.callback`, `device.token`
- Access: `auth.denied`, `access.denied`, `access.public_client`
- Claude Desktop: `desktop_bootstrap.serve`, `desktop_bootstrap.denied`
- Model traffic and spend: `inference`, `spend.blocked`
- Administration: `admin.denied`, `admin.limit.upsert`, `admin.limit.delete`

Fields differ from one event to another. A successful mint or refresh carries `sub`, `email`, `client_ip`, and the result.

An `inference` event concerns the upstream, the provider that served the request. It names that upstream, gives the response status, and includes any `upstream_request_id` or `upstream_cloud_request_id` that the upstream's support can look up. The first of these fields requires Claude Code v2.1.295 or later on the gateway server, and the second requires v2.1.311 or later.

Two more events have narrow purposes. `spend.metered` holds a request's tokens and estimated cost when you log spend by group with `admin.billing_group_tag`. `guardrail.trace` identifies the filter that fired and omits the text that matched.